# Worked example: tracing attribution for six requests

A Claude Console organization queries the Usage and Cost Analytics API (beta) with `group_by[]=actor&group_by[]=api_key_id`. The `actor` dimension names who a request is attributed to: a user, a service account, a federated cloud identity (an AWS or Google Cloud principal, for organizations that reach Claude through their cloud platform), or the API key itself when none of those stands behind the request. In grouped rows it is an object, and its `type` field identifies the kind.

Six kinds of traffic show up as follows.

1. **Priya runs a script with her personal key.** The `actor` is Priya, and `api_key_id` is her key's ID. A service account key behaves the same way, with the linked service account as `actor`.
2. **An older job uses a workspace key (legacy).** No identity is linked, so the key is the `actor` and its ID also fills `api_key_id`.
3. **A pipeline authenticates with a Workload Identity Federation token.** No key is involved, so `api_key_id` is `null`, as it is for requests made from the Claude Console. The `actor` is the service account that the token acts as.
4. **Marco signs in to Claude Code with his Claude Console account, and Claude Code creates a key.** The `actor` is Marco. `api_key_id` holds the new key's ID, and that key lives in the Claude Code workspace.
5. **Lena signs in to Claude Code without an API key.** She is still the `actor`, and `api_key_id` is `null`.
6. **A Claude Managed Agents session consumes tokens.** For some sessions the `actor` is an Anthropic-managed service account (`svac_...`) with a `null` `api_key_id`. It doesn't appear among the service accounts the organization created.

Usage that fits no identity has `actor: null`.